**Q: My Claude conversation got too long to continue. Now what? Wait for a reset?**

Resets belong to usage limits, which cap how much you use Claude over time. What you've hit is a length limit, which caps how long a single conversation can become. It's tied to the context window, the amount of information Claude can work with in one chat.

You have two ways forward. Start a new conversation, or use features like projects to handle larger amounts of information more efficiently. Projects use retrieval-augmented generation (RAG), which loads only relevant content into the context window.